Someone fixing a parsing bug in the Anthropic SDK for TypeScript wants to run just one test file and is surprised when several more suites start after it. The cause lies in how the anthropic-sdk-typescript repository is arranged. It is a single pnpm workspace, defined in `pnpm-workspace.yaml`, and only the root `package.json` pins `packageManager`. The script `./scripts/test` runs vitest first at the root and then in each platform package.

Extra arguments go to the root run only. She typed:

```sh
./scripts/test tests/lib/parser.test.ts
```

That narrows the root run to `tests/lib/parser.test.ts`, but it has no effect on what comes next. The suites of the platform packages still follow, which is the extra output she saw.